A Claude Enterprise team that wants a script to change the service credentials on one of its Claude Tag Bundles needs two things: an Enterprise Admin API key carrying the `write:claude_tag` scope, and `experimental-claude-tag-2026-10-21` sent as the beta header. Keys that had this scope beforehand qualify as they are. The calls go to the Claude Tag API, which added credential management as a beta capability for Claude Enterprise organizations on December 22, 2026.